**Q: I assume "complex" in the Claude Security plugin's Early Reachability Audit is just a judgment call made after reading the code. Correct?**

A: No. This audit, stage 2 of the attack-surface-analysis skill in the Claude Code plugin, defines complexity "by measures, not adjectives" and records numbers for every inventory item. The measures are the lines of code reachable on the path, the cyclomatic complexity of its functions, the count of message or record types accepted at the dispatch point, and the nesting depth and count of length or count fields in the formats parsed. Two more complete the list: the allocation, free and pointer arithmetic sites on the path in memory-unsafe languages, and the state variables written before the boundary (authentication, victim interaction or a required protocol transition).